**I'd like to bootstrap Claude Tag entirely from Terraform. Can I connect our Slack workspace with `anthropic_workspace` and then create a Bundle?**

Neither step is possible in Terraform. The Anthropic provider has no resource that connects a Slack workspace and none that creates a Bundle. You can do both in claude.ai.

The `anthropic_workspace` resource is a false lead despite its name: it manages a Claude Platform workspace and is unrelated to Claude Tag.

Once the workspace is connected and the Bundle exists, Terraform can take over from there. Use `anthropic_beta_claude_tag_slack_workspace` for the Slack workspace's settings and `anthropic_beta_claude_tag_bundle_target` to attach the Bundle to a channel or workspace. These resources use the Claude Tag API, a beta available only to Claude Enterprise organizations.